**An interface to orchestrate many coding models**

If development teams come to rely on several specialized AI models for different coding tasks, something could sit in front of those models and orchestrate them. One Anthropic customer foresees that multi-model future and wants to be the intelligent interface doing the orchestration, with Claude in a central role. Anthropic's Claude Platform case study attributes this vision to the AI coding assistant Tabnine.